Claude Duet coverage in the Compliance API is in beta: the remote session endpoints return these sessions to Claude Enterprise organizations with `product_surface` set to `claude_duet`. A session can gain messages while its `updated_at` stays the same, so refetch the transcript periodically from the messages endpoint, substituting the session's ID:

```bash
curl --fail-with-body -sS \
  "https://api.anthropic.com/v1/compliance/apps/sessions/remote/cse_01WpQrStUvXyZaBcDeFgHjK6/messages" \
  -H "x-api-key: $ANTHROPIC_COMPLIANCE_ACCESS_KEY" \
  -H "anthropic-version: 2026-10-21"
```